Thinking text that came without any display setting on Claude Haiku 4.5, Sonnet 4, Sonnet 4.5 or Sonnet 4.6 stops coming on Claude Sonnet 5.6, because the default is different. Those older models default to a mode that returns reasoning summaries. To keep that output on Sonnet 5.6, a Messages API request must ask for the mode explicitly, and it then receives the summaries together with the model's progress updates from between tool calls. The mode is called `"summarized"`, and it goes in the `display` field of the thinking configuration:

```json
"thinking": { "type": "adaptive", "display": "summarized" }
```